**`next_page` and `page` on List Review Notices**

`next_page` is the pagination cursor that `GET /v1/compliance/review/notices` returns next to the `data` array of notices, in the Claude API's beta Compliance API. It is null on the last page. To get the following page, send its value as the `page` query parameter, and leave `page` out to get the first page. The cursor is opaque, and it works only with the filters and sort order of the request that returned it.

```bash
curl -G https://api.anthropic.com/v1/compliance/review/notices \
    --data-urlencode "page=$NEXT_PAGE" \
    -H 'anthropic-version: 2026-10-21' \
    -H "Authorization: Bearer $ANTHROPIC_API_KEY"
```